**Checklist: Before You Send Claude an Example-Constrained Prompt**

Constraining with examples means placing a sample of the output you want in the prompt to Claude. Run through these checks, which draw on Anthropic's market-intelligence prompt, where Claude analyzes competitors.

- [ ] **The format is shown and not merely described.** A sample output is more effective than abstract instructions, so replace a paragraph about structure with the structure itself.
- [ ] **The input has its own tag.** The market-intelligence prompt wraps the competitor data in `<data>`, around a `{{DATA}}` placeholder.
- [ ] **The sample is announced.** "Output following this example format:" introduces it, apart from the data.
- [ ] **Nested parts are written out.** If one field contains several others, put the nesting in the sample.
- [ ] **Fields carry formatting hints.** A hint can be as short as "- Bullet points".
- [ ] **The last line names the job.** The example ends with "Now, analyze AcmeGiant and AcmeDataCo using this format."

The fourth and fifth checks look like this in the competitor template:

```xml
<swot>
  <strengths>- Bullet points</strengths>
  <weaknesses>- Bullet points</weaknesses>
  <opportunities>- Bullet points</opportunities>
  <threats>- Bullet points</threats>
</swot>
```

In the response that Anthropic shows, Claude reproduced all four inner tags for AcmeGiant and again for AcmeDataCo, and each tag held a bulleted list.

One check comes before the rest. If the output you need is JSON that follows a schema, use Claude's structured outputs feature in place of prompting techniques like this one, unless you need more flexibility than a schema allows.